An appliance maker generates repair summaries with Claude Fable 5.2, and technicians complain that the text reads like a string of fragments. The system prompt carries an old rule: "one instruction per sentence, in 20 words or fewer." The developer intends to fix the problem by adding Anthropic's suggested "Communicating clearly" text, which asks for self-contained reports aimed at a reader with little context.

Cleanup should come first. Claude Fable 5.2 adheres closely to writing style rules, and a hard cap like the 20-word limit can leave its prose choppy.

The developer goes through the style rules in the prompt, deletes those that are no longer needed, and only afterward adds the report-clarity text. These system prompt edits should apply to new conversations only, because resuming a stored conversation on Claude Fable 5.2 after changing `system` can produce a 400 error.